**My token works on other Zoom APIs, so why do the Phone endpoints answer "Zoom Phone Has Not Been Enabled" with code 2031?**

That combination is a common one: the error, codes `2013` and `2031`, can show up on Phone endpoints even when the same token works for other APIs or users. The phone reference in the Zoom plugin for Claude gives three checks. Confirm that `account_id` is present in the Server-to-Server token request and that the token comes from the account you expect. Confirm that the target users actually hold a Zoom Phone entitlement. Finally, confirm that the caller or admin context has permission for account-level Phone resources.